**We're on Claude Models on Google Cloud (Anthropic managed). I figured we still need to register the Google issuer and write a federation rule. Correct?**

No, you can skip that. If you use Claude Models on Google Cloud (Anthropic managed), you authenticate with Google Cloud credentials, and the Google Cloud Workload Identity Federation (WIF) setup isn't needed.

That setup serves a different case: a workload on Cloud Run, Cloud Functions, App Engine, Compute Engine, or GKE with Workload Identity that federates to the Claude API. There, you register `https://accounts.google.com` with Anthropic, bind a Google service account to an Anthropic service account, and swap a Google identity token for a short-lived Claude API access token. Your team's offering requires none of those steps.